# Timeline: a Bedrock memory store seen through Terraform attributes

The Anthropic Terraform provider's `anthropic_beta_bedrock_memory_store` data source reads a memory store on Amazon Bedrock, which is a named container for agent memories. Several of its read-only attributes record the stages of the store's life.

**At creation.** `created_at` holds the time when the store was created. `created_by` identifies the caller that created it, through the nested attributes `iam_user_actor`, `person_actor`, `role_actor` and `root_user_actor`. If no creator was recorded, `created_by` is null.

**While the store is unarchived.** `archived_at` stays null for as long as the store has not been archived. `updated_at` reports when the store was last changed.

**At archiving.** `archived_at` gives the time when the store was archived. Archiving also sets `updated_at`, but it does so the first time only. A later archive of the same store does not set `updated_at` again.

**Throughout.** Two attributes never change:

- `backend` says where the store's memories are kept. It has one nested attribute, `managed`, and the schema defines no fields inside `backend.managed`.
- `resource_arn` is the ARN of the memory store itself and not the ARN of an IAM role. A store that was created without one reports null here.

All three timestamps, `created_at`, `updated_at` and `archived_at`, have the type String. The provider is in public beta, so breaking changes may require configuration updates.